**`allowManagedPermissionRulesOnly` and parent settings from an embedding host**

`allowManagedPermissionRulesOnly` in Claude Code interacts with parent settings, which come from a host that embeds Claude Code. When parent settings apply, Claude Code treats them as part of the managed tier. Their `allow` rules and `additionalDirectories` are dropped. Their `deny` and `ask` rules are kept, except `Read` and `Edit` rules whose pattern starts with `!`. Whether or not the key is set, a host can't use a `!` rule to carve paths out of the managed rules.